Trying one of the Claude Code setups, skills or demos shared by Anthropic's DevRel team involves no installation or configuration step at the root of the repository. The instructions are in the chosen entry's own folder, under the README heading "Run it". This works because every entry in anthropics/claude-code-playground on GitHub stands alone.